Finding out "which of our current protections work, and which need work" was a goal Anthropic set in August 2025 for its browser-using AI. The company said it would get that answer by partnering with trusted users under authentic conditions, since its internal testing could not replicate real-world browsing in full. The vehicle for this partnership was the research preview of Claude in Chrome, an extension that lets Claude act inside the browser at a user's instruction.